**Q: I'm new to administering Claude Code and want to deliver a custom status line and a hook to everyone through server-managed settings. Will my teammates have to accept anything?**

They will in sessions where Claude Code asks for approval, which means interactive sessions such as those fetching the settings with an API key, `CLAUDE_CODE_OAUTH_TOKEN`, or a Claude apps gateway sign-in. In those sessions `statusLine` needs approval because it executes a shell command, as do `apiKeyHelper` and `otelHeadersHelper`. Any hook definition needs approval too, and so do certain custom `env` variables, such as proxy and base-URL variables. Claude Code exits if a user rejects them. On v2.1.315 or later, qualifying Team or Enterprise claude.ai logins saved by `/login` or `claude auth login` receive these settings with no dialog.